**Q: Comparing packet captures before switching self-hosted Claude Managed Agents to Microsoft Foundry. What should differ from the Claude API, and what stays?**

The destination changes. With Microsoft Foundry as the inference provider (the service that answers model calls), the server connects to Microsoft Foundry and has no direct connection to Anthropic. The three ID headers also disappear: `anthropic-managed-agents-session-id`, `anthropic-managed-agents-agent-id`, and `anthropic-managed-agents-environment-id` are sent only when the provider is the Claude API.

Two identifiers stay. Foundry calls still have the `User-Agent` header that names the server software and version, and they still carry `metadata.user_id` in the body, `cma-server` by default.

One thing that a capture won't show: Anthropic still operates the model and processes the calls that go through Microsoft Foundry.